**First Helm upgrade of an MCP tunnel for me. Why is there an `@sha256` part after the chart version, and what is `rendered.yaml` for?**

The reference pins the chart by version and digest, so you render exactly the chart that you verified. From the directory holding `values.yaml`, run:

```bash
helm template mcp-tunnel \
  oci://us-docker.pkg.dev/anthropic-public-registry/charts/tunnel:<chart-version>@<chart-digest> \
  -n mcp-tunnel \
  -f values.yaml > rendered.yaml
```

Use your install's name if it isn't `mcp-tunnel`. The rendered file is your checkpoint for the Claude Enterprise tunnel upgrade: read each `image` entry and continue only if every one has a digest that you verified or built for this release. Also confirm that the install you name is not a research preview install of chart 2, because chart 3 must not be deployed over one.